**Split-pane teammates refusing a lead's messages from March 2, 2027**

In a Claude Code agent team, a lead running any version between 2.1.323 and 2.1.347 has its messages refused by new split-pane teammates from March 2, 2027. The Claude Code 2.1.359 release of January 5, 2027 gave notice of this date. Restarting the lead resolves it. Alternatively, leave the lead running and enter `/config teammateMode=in-process` in it.